Midway through a budget review, Obinna, a finance controller at a software agency, needs a table with one row per colleague. Each row should show how much that person is allowed to spend on Claude and how much they have spent so far in the current period.

List Effective Spend Limits, an operation in the Claude Platform Organization API, returns both figures. It lists each member's effective spend limit together with the member's period-to-date spend:

```
GET /v1/organizations/spend_limits/effective
```

A member is a user who belongs to the organization. The path takes no user ID, because the operation lists the members. Obinna can fill both columns of his table from this one endpoint, taking the cap from the effective spend limit and the running total from the period-to-date spend.